**Q: I'm new to all this. My company says it's setting up MCP servers with "enterprise-managed" access. Will I need another password and an approval pop-up for every tool?**

No on both counts. With the Enterprise-Managed Authorization extension for the Model Context Protocol (MCP), you authenticate once through single sign-on (SSO) using your corporate identity. Those are the same credentials you already use for email, Slack and other work tools.

After that login, your company's identity provider, the system that handles corporate sign-in, issues tokens that grant access to MCP servers. You don't see additional authorization prompts for each server. Keep in mind that this covers approved MCP servers only: the identity provider grants or denies access based on organizational policy, so signing in does not open up servers you aren't authorized to use.